**Decision guide: sending a contract summary outside legal**

This guide follows the stakeholder-summary skill in the commercial-legal plugin of Anthropic's claude-for-legal GitHub repository, which rewrites a completed contract review for a business reader.

**Is this the right skill?** It is when a review is done and must reach someone outside legal, or when the request sounds like "non-legal summary", "explain this to procurement", "summarize for the business" or "write this up for [stakeholder]".

**Has a destination been named?** A channel, a distribution list, a counterparty and "everyone" all count. In that case the skill has Claude ask, before producing output, whether the destination is inside the privilege circle, meaning the people who can receive the document without its protection being lost.

**Which destinations fall outside?** The skill says the protection is waived by public channels, company-wide lists, the counterparty or opposing counsel, vendors, and, for work product, clients.

**What if the destination looks outside?** Claude is told to flag it and offer three choices:

- (a) the privileged version, for legal only
- (b) a sanitized version for the broader channel
- (c) both

The skill forbids silently applying a privileged header and then helping the user paste the text somewhere that header will not protect it.

**Who will read it?** The content depends on the reader. The skill's audience table gives finance total cost of ownership, renewal price risk and off-balance-sheet commitments, and leaves out governing law. For security or IT, it covers data handling, subprocessors, SOC 2 and where data lives, and nothing else. An executive sponsor wants to know whether the deal will embarrass the company and whether legal is a blocker, without the details.